A concert-ticketing chatbot is consolidating on Claude Sonnet 5.5. Its open conversations were started on a mix of Claude Sonnet 5, Claude Haiku 4.5 and Claude Opus 5, and the developer needs to know which will carry their reasoning across.

On the Claude API, each `thinking` block's `signature` records its model. Claude Sonnet 5.5 reads blocks from Claude Sonnet 5, Claude Opus 4.8, Claude Haiku 4.5 and earlier models, and from Claude Haiku 5.5. It does not read blocks from Claude Opus 5, Claude Opus 5.5, or any Claude Fable or Claude Mythos model.

The Claude Sonnet 5 and Claude Haiku 4.5 chats move with reasoning intact. The Claude Opus 5 chats still work, returning 200 in both `prefix_mismatch_behavior` modes (`"error"` and `"drop_block"`), but their blocks are dropped as `model_binding_mismatch`. Finishing those chats on Claude Opus 5 keeps the reasoning in use.